**We want to point a workspace at a different bucket this week. Our reviewers can just answer the pending Safety Cases afterward, right?**

They should answer first. Under Enterprise Frontier Safeguards (EFS, in beta) with customer-owned storage, your team responds to a Safety Case by creating a response file in your bucket, such as `<organization ID>/review-responses/<case_id>.json`. If the workspace's bucket is changed or removed first, Anthropic might not read that file.

The safe order has three parts: respond to every open Safety Case for the workspace, wait until those cases close, and only then change the bucket. Removing the bucket outright carries the same risk as swapping it. Talk to your Anthropic account team before you select another bucket, too.